**How to move to the new Beautiful.ai plugin and get a deck out of it**

This guide follows the Claude marketplace listing on claude.com for the new Beautiful.ai plugin, which creates and edits presentations together with the user in a chat.

1. **Disconnect the old Beautiful.ai connector.** If you have the older Beautiful.ai connector connected, remove that connection. The listing gives the instruction and its reason in one sentence: "Disconnect the old Beautiful.ai connector to avoid duplicate tools."

2. **Describe the presentation you need.** Write the request in the chat. The listing says that a description is what the plugin works from, and that you get back a designed deck.

3. **Look for the deck in your workspace.** According to the listing, the deck lands in your workspace and is made on your Brand Kit.

4. **Choose what happens to the deck next.** The listing offers four routes:
   - export the deck to PDF
   - export the deck to PowerPoint
   - share the deck
   - open the deck in the editor

PDF and PowerPoint are the two export formats that the listing names. Sharing the deck and opening it in the editor are listed alongside them as separate options. Step 1 applies to people who have the old connector, while steps 2 to 4 describe the path from a written request to a deck that is exported, shared or opened for editing.